**One number on the dashboard isn't enough**

*We changed how thinking is displayed in our Claude API app, and something now appears on screen much earlier. My manager wants to ship on that result. Are we done?*

Not yet. You measured the right headline number: for streaming and thinking-display changes, it is the time until the user first sees anything. Two more belong beside it, namely time to first text and time to finish. A display setting can put something on screen early while making the answer itself arrive later, and only those two numbers reveal that. After the timing, run your eval, the quality check on your own tasks, exactly as you would for any other latency change. Ship once you have all three timings and the eval result.